`computer_20251124` is the earlier computer use tool, which Claude Fable 5.1 accepts with the `computer-use-2025-11-24` beta header. Declaring it in a request to Claude Fable 5.2 or Claude Mythos 5.2 returns a 400 `invalid_request_error` on every platform except Amazon Bedrock. Both models support computer use through the `computer_toolset_20260801` toolset. On Amazon Bedrock they still accept the earlier tool, and with the InvokeModel API the request body carries the beta value:

```json
"anthropic_beta": ["computer-use-2025-11-24"]
```